No query will show the tokens a Claude Console organization is consuming in the UTC minute, hour or day that is still running. With `1m` intervals the newest result is a minute that has already ended, and `1h` and `1d` intervals work the same way. Spending follows a daily schedule: Tuesday's costs can't be read until Tuesday is over in UTC, and the latest day's total may be partial even then. This completed-buckets-only rule belongs to the legacy Usage and Cost API on Claude Platform.